**Q: Can Claude Code subagents span multiple sessions?**

No. A subagent, which is a specialized assistant that Claude delegates a task to, works within a single Claude Code session. It runs in its own context window and returns a summary to the conversation, but having a separate context window doesn't make it a way to coordinate several sessions.

If your work has to extend across several sessions, look at running agents in parallel in Claude Code instead. Subagents fit side tasks inside one session, such as searching a codebase or reading through logs without filling the main conversation.